The `CLAUDE.md` guide of `anthropic-sdk-csharp`, Anthropic's official C# SDK, addresses how to test request-shaping code. It says that asserting on the exact wire request, both body and headers, is what makes such a test meaningful. It warns that fixtures shouldn't enshrine shapes the real API would reject. The guide also records a practical detail for header assertions: headers captured from a real socket arrive comma-folded into one line.